The Macaly Cloud plugin, which lets Claude build and publish websites and web apps, provides 20 tools according to its Claude marketplace listing. Seven of them have names that concern apps and their deployment:

```
create_app
duplicate_app
preview_app
publish_app
connect_domain
get_deployment
get_logs
```

The listing gives these tools by name only. The other 13 include tools for files, media, projects and teams.